**Leaving `CLAUDE_CODE_TOOL_MEMORY_CGROUP_EXCLUDE` unset**

`CLAUDE_CODE_TOOL_MEMORY_CGROUP_EXCLUDE` (Claude Code v2.1.246 or later) names the process kinds, such as `mcp` or `lsp`, that are exempt from the Linux and WSL memory cap set by `CLAUDE_CODE_TOOL_MEMORY_LIMIT`. When it has no value, Claude Code decides which kinds beyond Bash, PowerShell, and Monitor commands are capped by reading configuration that Anthropic delivers from the server. That set can change over time. Give the variable a value whenever you need the set to stay fixed.